A freelance journalist named Tomasz is writing about AI companies that send people to work in charities. His editor wants two details checked for Anthropic's fellowship: which outside organizations help run it, and what reason the company gives for doing it.

The fellowship is Claude Corps, which embeds early-career, AI-trained fellows in nonprofits for 12 months. Anthropic partners with two organizations to run it, CodePath and Social Finance. On the second question, Anthropic describes Claude Corps as part of its broader commitment to extend AI's benefits beyond the tech sector, and Tomasz should attribute that framing to the company. For more on both points, the on-demand webinar "Claude Corps: How to Become a Host Organization" lists a segment called "Why Anthropic is doing this," which covers how the program fits that commitment and why Anthropic is partnering with CodePath and Social Finance.